A nightly export job crashes halfway through collecting a company's Claude spend. Tomás, the data engineer on call, had built it to save its position, so he resumes it the next morning. The very first request fails with HTTP 410, and retrying it changes nothing.

The job reads the Claude API's Get Cost By Dimension endpoint (`GET /v1/organizations/analytics/cost`, in beta). Its saved position is the `next_page` cursor, the opaque value passed as the `page` parameter to fetch the following page. Such a cursor can expire after the underlying data refreshes, and the data is typically refreshed every 4 hours. A request with an expired cursor returns HTTP 410, and pagination must restart from the first page.

Tomás changes the job to treat 410 as a restart signal: it sends the original query again without `page`, then follows the new `next_page` values until `has_more` is false.